**I've been asked to build a nightly plugin security check. What's the overall shape?**

*First week on this. We're on Claude Enterprise, and I don't know where to begin with the Plugins API.*

Structure the job in four stages:

1. **List.** Call `GET /v1/organizations/plugins?limit=100` and keep paging until `next_page` is `null`. Cover every plugin on every run.
2. **Flag.** Test each plugin's `reach` (how far its served version extends on members' machines and beyond) and `content_scan` (that version's scan result).
3. **Download.** Fetch the flagged versions' archives with `GET /v1/organizations/plugins/{plugin_id}/versions/{version}/content` for review.
4. **Withdraw if needed.** You can take a plugin away from members during review. Organization-owned plugins have a reversible option, and there is also a permanent one.

These endpoints require an Enterprise Admin API key, and the `GET` calls accept `read:plugins`.